A bioinformatics engineer at a core facility has inherited a folder holding a trained cell annotation model. He needs to attach a new dataset to it and wants to know which calls to make and in what order.

The scArches workflow answers this. It appears in the label transfer guide of the scvi-tools skill, in Anthropic's bio-research plugin. scArches extends a scANVI reference model without retraining it from scratch. He first loads the saved reference, then calls `freeze_layers()`, which the guide labels "surgery", the step that prepares the model for query integration. Two more calls map the query, meaning the new unannotated data:

```python
scanvi_ref = scvi.model.SCANVI.load("reference_model/")
scanvi_ref.freeze_layers()

scvi.model.SCANVI.prepare_query_anndata(adata_query, scanvi_ref)
scanvi_query = scvi.model.SCANVI.load_query_data(adata_query, scanvi_ref)
```

The result, `scanvi_query`, is the query model that he trains next.